While reading logs for a fiction-writing assistant built on Claude through Amazon Bedrock, Aiko finds a reply in which the model's usual readable working-out has been replaced by a long string of scrambled bytes. She assumes it is corrupt and plans to strip it from the conversation history.

Nothing is broken. Her app uses extended thinking, in which Claude reasons before giving its final response, and sometimes that thinking is flagged by safety systems. When this happens, the response contains a `redactedContent` field instead of readable thinking text. It sits inside `reasoningContent` as an encrypted byte string, and the message still has its text part.

Aiko cannot read the redacted content as a developer, but it remains functional. She can pass it back to Claude in future conversations without losing context, so her code can keep the field in the history as it arrived.